With `unrestricted` as its networking mode, a Claude Managed Agents (beta) cloud environment lets the agent change external sites and not merely read them. Through the `bash` tool it can post data, submit forms, call APIs and run scripts that modify data elsewhere. On some sites, even a request that only fetches a URL changes data. The agent acts on the developer's behalf, so its actions can violate a site's terms of service or create accounts and records there.